Legacy zero data retention (Legacy ZDR) on Claude in Microsoft Foundry covers the features that Anthropic's feature eligibility table marks as eligible, not every feature. That table doesn't settle availability on Foundry; the feature support list for Claude in Microsoft Foundry shows which of the eligible features Foundry offers. Legacy ZDR also has exclusions, which Anthropic lists as what Legacy ZDR does not cover.